# Pre-switch diagnosis: a live support agent that uses the MCP connector

A support agent on Claude Opus 5.5 holds open Messages API conversations, reaches its tools through the MCP (Model Context Protocol) connector, and uses compaction. The team plans to move it to Claude Opus 5.6 (`claude-opus-5-6`). Each finding below is paired with its fix.

**The app rewrites old turns and discards thinking blocks.** Stop both. Leave earlier turns as they are and return every thinking block.

**The MCP tool list is not pinned.** Pin it. Pinning MCP tool lists is a beta feature for users of the MCP connector.

**The API rejects an MCP server's name.** Give that server a new name.

**The chat client waits for text.** Show progress and avoid timeouts. The same step applies to apps that stream summaries or use LiteLLM.

Those four fixes apply to code from Claude Opus 5.5, 5, 4.8, 4.7, 4.6, 4.5, 4.1, Claude Sonnet 5.5, or Claude Sonnet 5. The next three apply whichever model you leave.

**The plan trims history at the moment of the switch.** A conversation that changes models should go on sending its full history.

**Compaction has little space for its summary.** Leave room for long summaries.

**A migration edit to `system` or `tools` is scheduled for open chats.** Apply it to new conversations. To apply it in a running one, you might have to drop the failing blocks. Ruby spells the first field `system_`, and C# and Go use `System` and `Tools`.

Other migration steps depend on the starting model, so a team leaving a different model has its own additional list.